Sandbox code that starts a new session, edits an agent, changes an environment or deployment, sends a session event, or runs or unpauses a deployment can receive a 400 from the Claude API even though its key belongs to the session's own organization. Using another organization's key yields 400 or 403 for the same requests. The cause is the restriction on `limited` cloud sandboxes in Claude Managed Agents (beta), which covers these calls for keys from any organization and rolls out in stages beginning December 14, 2026.